Comparing a project-filtered activity pull with an unfiltered one can show a mismatch in chat messages for the same user, with the filtered figure higher. The unfiltered response places some project chat messages under `chat_cowork_unified_metrics.sessions.message_count`, which explains the gap. Filtered results can also list more users, a later `last_activity_date`, and larger `distinct_conversation_count` and `message_count` values. These effects trace to the project fix set for November 24, 2026, which changed the Claude Enterprise Analytics API's List User Activity endpoint when it is filtered by `project_id`.